Near-identical agents multiplying with every run, extra latency before each session starts, and no usable versions to roll back to or compare are symptoms with a shared cause in a Claude Managed Agents (beta) application. An agent is a persisted, versioned config meant to be created once and referenced by many sessions. When application code builds a new one each time it is invoked, the earlier ones are left orphaned. The call responsible is `agents.create()` placed on the path that every invocation takes.